**Troubleshooting: "I can't tell whether my subagent ran" (TypeScript Claude Agent SDK)**

**Symptom.** You defined a subagent, meaning a separate agent instance for a focused subtask, and the program prints an answer with no sign of who produced it.

```typescript
import { query } from "@anthropic-ai/claude-agent-sdk";

for await (const message of query({
  prompt: "Review the authentication module for security issues",
  options: {
    allowedTools: ["Read", "Grep", "Glob", "Agent", "Bash(npm test *)"],
    agents: {
      "code-reviewer": {
        description: "Expert code review specialist. Use for quality, security, and maintainability reviews.",
        prompt: "You are a code review specialist.",
        tools: ["Read", "Grep", "Glob"],
        model: "sonnet"
      }
    }
  }
})) {
  if ("result" in message) console.log(message.result);
}
```

**The definition is fine.** A plain object keyed by name inside `options.agents` is the correct TypeScript shape. Subagents are invoked through the `Agent` tool, which this code auto-approves in `allowedTools` (`allowed_tools` in Python).

**Why the output is silent.** The test `"result" in message` logs the final result and nothing else. The Python equivalent, `if hasattr(message, "result"): print(message.result)`, behaves the same way. A printed result looks alike whether Claude delegated or answered directly.

**Why the parent conversation holds little trace.** A subagent works in its own conversation, which starts fresh unless the subagent is a fork. Fork or not, its intermediate tool calls and results stay inside it, and only its final message goes back to the parent.

**Another possibility.** Your subagent is not the only one available. Claude can call the built-in `general-purpose` subagent via the Agent tool at any time, with no definition from you.

**Fix.** Add a separate step that detects the subagent invocation instead of relying on the final result.